**Q: I read that `dir/**` patterns in Claude Code hook conditions got narrower. I'm assuming my `deny` and `ask` permission rules weren't touched by that and still match at any depth?**

Your assumption holds. The change in Claude Code 2.1.214 applied to hook `if:` conditions. A single-segment `dir/**` condition now matches only `<cwd>/dir`, the directory of that name directly under the current working directory. For a hook condition that should match the directory at any depth, write the pattern with a leading `**/`:

```
**/dir/**
```

The `deny` and `ask` permission rules kept their any-depth match. The same `dir/**` text therefore covers less in a hook's `if:` condition than in one of those rules.